**Q: Am I right that the release-notes example skill only looks at commits made after the last git tag?**

That is right. The `release-notes` example in the claude-code-setup plugin's skills reference describes itself as generating release notes from commits since the last tag. It pulls in two pieces of live data through dynamic context injection, in which Claude Code substitutes a command's output for the command before Claude reads the skill:

```yaml
---
name: release-notes
description: Generate release notes from commits since last tag
disable-model-invocation: true
---

## Recent Changes
- Commits since last tag: !`git log $(git describe --tags --abbrev=0)..HEAD --oneline`
- Last tag: !`git describe --tags --abbrev=0`
```

The first command lists the commits between the last tag and `HEAD`, and the second supplies the tag itself. With `disable-model-invocation: true`, the skill runs only when a user invokes it.